**In Unified Claude, where does the work go once a conversation needs code or files? My understanding is that it starts as chat and moves to a cloud sandbox that Anthropic runs.**

Your understanding is correct. Unified Claude, the single experience for chat and Cowork in Claude Enterprise, opens every conversation as a chat. When a task needs code or files, Claude continues it in an Anthropic-managed cloud sandbox. Because every conversation has the same starting point, members of an organization with Unified Claude on don't choose chat or Cowork up front. Anthropic described this flow in the changelog entry that announced general availability for Claude Enterprise organizations on web, desktop, and mobile.